Process standards, in the Claude Academy course "AI Fluency for Creative Work", live at the step level. Process is one of three layers of a creative practice, alongside Product and Performance, and each layer gets explicit standards to evaluate work against. Setting Process standards step by step is what lets a creator judge whether AI, used at a given step, served the work or undermined it.